# Upgrade memo: Claude Code version thresholds for our team

Several Claude Code behaviors that we rely on depend on the installed version. Here they are from oldest threshold to newest.

**v2.1.221: worktree isolation for `/fork`.** `/fork` copies a conversation into a background session. From this version, Claude Code tells the copy to create its own worktree before making code changes. The exception is a copy that edits in place.

**v2.1.284: `on` and `off` for ultracode.** `/effort ultracode on` and `/effort ultracode off` need this version. `/effort ultracode` and `/effort ultracode on` both enable ultracode for the session, and `off` disables it. The `ultracode` settings key is the form that persists.

**v2.1.329: publishing with `/design-sync`.** This skill publishes a repo's React design system to claude.ai as a Design System artifact, optionally with a name such as `/design-sync Acme DS`. If the version is too old or the session doesn't meet the requirements, the sync stops. Upgrading won't help on third-party providers or through a Claude apps gateway, where the command is unavailable.

**v2.1.346: `/eval-builder`.** The skill tests `/code-review` against a repository's past bugs and tunes `REVIEW.md` from the results, or it tests a Claude Approvals custom classifier. It also requires a Claude subscription sign-in and feature-flag fetching.

**v2.1.349: three commands removed.** This version removed `/design consent`, `/design revoke`, and `/design-login`, since standalone Claude Design at claude.ai/design has closed. `/design-sync` works without them now. Teammates on earlier versions should run `/design-login` if `/design-sync` asks for it.